**Do we need to connect Purview to Claude to see sensitivity labels on uploads?**

*Our documents carry Microsoft Purview labels like "Confidential". I assumed I'd have to register an integration on the Microsoft side before Claude's Compliance API could report them. Where do I start?*

No work is needed on the Microsoft side. Anthropic gets the label from the uploaded file itself, so Microsoft Purview requires no setup. The Compliance API reports Microsoft Purview Information Protection sensitivity labels (MIP labels), the classifications organizations apply to files, for four formats: Word, Excel, PowerPoint, and PDF. It covers files that members upload to a chat or a project, and it shows the labels each file carried when it was uploaded. The feature is in beta for Claude Enterprise organizations, and some organizations don't receive labels.